**Q: Max subscriber here. Sending files to connected apps is already on for my plan?**

Yes. Claude's connector file transfers, the feature for asking Claude to send a file to a connected app or save a file that the app offers, are on for Pro, Max, and Ultra plans. Those three differ from Team and Enterprise plans, where transfers stay off until an owner turns them on. Two limits still apply on a Max plan. The app has to be a directory connector whose developer has added file support, and the feature is not available in Claude Code on the web, although it is generally available on the web, Claude Desktop, iOS, Android, and Claude Code otherwise.